"I added the new public key, but the pharmacy inventory service still sees only the old one," a developer reports while replacing the key that signs agent tokens. On self-hosted Claude Managed Agents, editing the settings doesn't change what the web host serves.

The setting for rotation is `agent_identity.published_key_files`, the paths of extra PEM public keys for the key set, which is the published collection of the issuer's public keys. After listing the key, the developer has three steps left:

1. Give the list to `export-issuer`.
2. Publish the files it produces again.
3. Update the key set at every URL that serves the keys.

Until the files are republished, the list doesn't reach the web host. Listing a key also doesn't make the server sign with it. The signing key is the one named by `key_file`, `key_secret`, or `kms_key`.